**Q: Why does the Claude for Manufacturing morning report show two downtime rankings? I've run plants for years on one list sorted by minutes.**

The two rankings describe different problems. The plugin's daily-production-report skill ranks the downtime log by total minutes and by frequency, and it always shows both. Its reasoning is that one long outage and forty chronic small stoppages can add up to the same minutes, and the chronic stoppages are usually the more fixable of the two. A single ranking hides whichever problem it does not sort by, so a minutes-only list can bury the repeat stoppages and a frequency-only list can bury the long outage.